**Q: I recall MagicSchool scoring in the 90s on a Common Sense Media privacy rating. Is my memory correct?**

Your memory holds: MagicSchool earned a 93% privacy rating from Common Sense Media. Anthropic's case study on the Claude-powered K-12 platform says this score significantly outperforms other AI platforms and credits it to MagicSchool's commitment to privacy and responsible AI use. Founder Adeel Khan emphasized, "We take this very, very seriously." The 93% figure belongs to MagicSchool itself and is separate from the "minimal risk" rating that Common Sense Media gave Anthropic, which was one reason MagicSchool moved many of its tools to Claude.